A travel-planning agent on Claude Managed Agents needs clearer instructions and one additional tool. It is still the travel planner, so the change belongs on the existing agent. Later the same company wants an agent that drafts job postings, which is another purpose and would be called something else, so it is created as a separate agent. The dividing question is whether the `name` would stay the same. If it would, the change goes through the update call, `POST /v1/agents/{id}`.